**`allowed_tools` does not remove `Agent`**

The `allowed_tools` field of a Claude Code plugin eval case lists read-only tools, such as `Read`, `Grep`, `Skill` and `Agent`, that `claude plugin eval` pre-approves without a grant. Leaving `Agent` out of this list is not a way to block it: Claude can still call `Agent` during the run. Actual removal needs a separate step, either the `--disallow-tools` command option for all cases or the `disallowed_tools` field for a single case, both of which require Claude Code v2.1.299 or later.